**Q: I've got `docker *` excluded from the Claude Code sandbox, but when Claude runs `npm ci && docker build .` the Docker step is sandboxed anyway. Doesn't a match on part of the line count?**

It doesn't. Entries in `sandbox.excludedCommands`, the list of command patterns that Claude Code runs outside the Bash sandbox, take a Bash call out of the sandbox only when they cover every command in it. Your call has two commands, and `docker *` covers only the second, so the whole call stays sandboxed.

Full coverage is necessary but not always enough. Some call shapes stay sandboxed even when the entries cover every command, such as a call that contains `cd`, a subshell, or a redirection to a file.